**Why an idle agent is the wrong thing to size for**

An agent process uses more memory the longer its session runs and the more tool activity it performs, so a container sized from idle measurements can turn out too small. A team hosting the Claude Agent SDK on its own infrastructure should plan around its real session lengths and the number of sessions it runs at once. As a first allocation, before that sizing work is done, each newly started agent can reasonably be given 1 CPU, 1 GiB of memory, and 5 GiB of disk.